To compare answer quality, an online chess tutor splits its students evenly between Claude Opus 5.6 and Claude Opus 5.5, sending `speed: "fast"` on every request. The developer expects the experiment to double the quick-reply capacity, so each model gets a throttle set to the full limit. Both groups soon see 429 errors.

Requests with `speed: "fast"` use fast mode, whose rate limits are separate from standard rate limits. Claude Opus 5.6 and Claude Opus 5.5 share one fast mode rate limit on platforms where both models have fast mode. Fast traffic to either model draws from the same allowance, so splitting students between the two adds nothing.

The tutor needs one throttle for the combined fast mode traffic of both models. When a 429 does arrive, it carries a `retry-after` header, and the tutor should wait that many seconds before retrying.